**zoomSdk.getMeetingUUID() as a room identifier**

`zoomSdk.getMeetingUUID()` returns the value that the Zoom plugin's Collaborative Apps guide, in Anthropic's knowledge-work-plugins repository, uses as the room identifier when a Zoom App synchronizes shared state. The UUID is the same for all participants in the same meeting or room. Breakout rooms are the exception to watch for, because the UUID is different there.

```javascript
const { meetingUUID } = await zoomSdk.getMeetingUUID();
// Same UUID for all participants in the same meeting/room
// Different UUID in breakout rooms
```